The Description-Discernment loop drives higher-quality outputs through back-and-forth collaboration with an AI. It joins two competencies of the 4D Framework, whose full set is Delegation, Description, Discernment and Diligence. The Claude Academy course "AI Fluency for small businesses" teaches the framework as the foundation of AI Fluency and lists this loop among the key takeaways of its first lesson.